**Four newer Claude models need an extra check on Bedrock**

Anyone running Claude Opus 5.6, Claude Sonnet 5.6, Claude Fable 5.2 or Claude Mythos 5.2 on Amazon Bedrock reaches them through `bedrock-runtime` alone, so that endpoint's own limits govern, and counting tokens is unconfirmed for Fable 5.2 and Mythos 5.2. Otherwise Bedrock matches the Claude API, Claude Platform on AWS, Vertex AI and Microsoft Foundry on a generally available set: the core API (Messages, streaming, tool use), PDF input, citations, search results content blocks, extended thinking, adaptive thinking and effort, token counting, 1M context windows, and the bash, text editor and memory tools that the client implements.